Ingrid covers two companies: a mature business in an industry where rivals keep merging, and a young fast grower. She doubts that one blend of valuation approaches suits both. The valuation-methodologies reference of the initiating-coverage skill (equity-research plugin, Anthropic's anthropics/financial-services repository) adjusts method weights on four grounds.

Higher confidence in forecasts raises the weight on discounted cash flow (DCF). Bull or bear market conditions affect the reliability of trading comps, the multiples of similar public companies. The weight on precedent transactions, meaning past M&A deals, is higher if the company is in play or its industry is consolidating. Finally, mature companies get more weight on comps, while growth companies get more weight on DCF. For Ingrid, the mature business leans toward comps and precedent deals, and the fast grower leans toward DCF.